**Q: bubblewrap and socat are installed in the distro, yet a WSL Code session in Claude Desktop on 3P wrote outside our allowed folders without a prompt. How is that possible?**

Other settings may have replaced Desktop's. In a WSL session in Claude Desktop on 3P (third-party), any of these replace Desktop's session settings:

- Claude Code's server-managed settings
- managed settings in the distro
- a Windows policy with `wslInheritsWindowsSettings`

The session can then run with no sandbox, with or without bubblewrap and socat. Shell commands can read the Windows drives under `/mnt` and write outside `allowedWorkspaceFolders`, with no prompt in Auto or bypass mode.

If the settings in force set `parentSettingsBehavior` to `merge`, Desktop's settings stay. Even so, the settings in force can undo them, so review what they contain.